**Q: What file operations does Claude's Text Editor Tool cover?**

Five kinds of operation are available through the Text Editor Tool, which is Claude's built-in tool for working with files and directories:

- Viewing the contents of a file or a directory
- Viewing a specific range of lines in a file
- Replacing text in a file
- Creating a new file
- Inserting text at a specific line number

Claude requests these operations, but it doesn't execute them itself. Only the tool's JSON schema is built into Claude, so your application needs functions that perform each requested operation on the file system and return the result to Claude.